**Q: Pass or fail is too coarse for us. Can a Claude Approvals rule see how serious Code Review's open findings are?**

Yes. The prebuilt classifier `claude/code_review` answers `pass` or `fail` depending on whether a finished review left an Important finding open, but it also exposes the severity of the review's open findings. Write `claude/code_review.severity` in a rule in your policy file, `.claude/approvals.yml`, to read it.

The severity takes one of three values: `none`, `minimal`, or `high`. Those exact words are what the rule sees. This works in Claude Approvals, which is in public beta for organizations on Team and Enterprise plans.